**Using Claude Platform on AWS from Python**

Python developers who work with Claude Platform on AWS have a client built for that platform in the Anthropic Python SDK. A project pinned to 0.100.0 (2026-05-06) or an older release predates it, because it shipped on 2026-05-11. The addition is known as the AWS client, and version 0.101.0 introduced it.